`authorize_employee_partner`, `authorize_integration_partner` and `cancel_implementation` are three of the tools that the Claude marketplace lists for the Check server. Check is a US payroll infrastructure platform, and its server connects Claude to the Check Payroll API. The first two names share the `authorize_` prefix, while the third shares `cancel_` with another listed tool, `cancel_payment`.